A procurement lead, Oren, forwards a bundle to legal: a master services contract with an order form stapled behind it that renews automatically. It doesn't fit one category, and he asks whether counsel will have to choose.

No choice is forced, because the `/commercial-legal:review` skill in Anthropic's Commercial Counsel plugin lets more than one review skill apply to the same agreement. It lists three common combinations. A Master Services Agreement (MSA) with a Data Processing Addendum (DPA) exhibit goes to vendor-agreement-review, with the DPA noted. A SaaS subscription with an Order Form and a Service Level Agreement exhibit goes to saas-msa-review, which covers all three documents. An MSA with an auto-renewing Order Form goes to vendor-agreement-review plus the saas-msa-review overlay. Oren's bundle is the third case.